X Ads - Automations.app is a plugin listed on the Claude marketplace. It bundles 12 skills for X Ads, the advertising platform also known as Twitter Ads, and the listing describes those skills as read-only. They cover seven areas of advertising work: campaign planning, delivery, creative, audiences, conversion tracking, attribution and optimization.